# Recipe: a slow report export with async tools

A nightly export is as good a candidate for async tools as a deploy. With this beta feature of Claude Managed Agents (header `managed-agents-2026-04-01`), the user doesn't sit idle until a slow custom tool ends: the client asks the agent for other work, and the agent can write it during the run. The recipe uses the Python SDK.

**1. Define the tool.** Use an ordinary custom tool definition in the agent's `tools` list. Nothing in it mentions async behavior; async tools are turned on when the session is created.

```python
{
    "type": "custom",
    "name": "export_report",
    "description": "Export a report by name",
    "input_schema": {
        "type": "object",
        "properties": {"report": {"type": "string", "description": "Report name"}},
        "required": ["report"],
    },
}
```

**2. Guard the work.** A call stays open until it has a result, so a crash in your `run_export` function must still produce one.

```python
def export(call_id: str, tool_input: dict[str, object]) -> None:
    try:
        text, is_error = run_export(tool_input), False
    except Exception as error:
        text, is_error = f"Export failed: {error}", True
    client.beta.sessions.events.send(
        session_id,
        events=[{
            "type": "user.custom_tool_result",
            "custom_tool_use_id": call_id,
            "content": [{"type": "text", "text": text}],
            "is_error": is_error,
        }],
    )
```

**3. Start it off the main loop.** Inside the `match event.type` statement that reads the session's event stream, select the call by name, hand it to a thread, and send the second request with a helper that posts a `user.message`.

```python
case "agent.custom_tool_use" if event.name == "export_report":
    threading.Thread(target=export, args=(event.id, event.input)).start()
    send_message("While that runs, draft the cover email.")
```

Because the export occupies its own thread, the loop goes straight back to reading events. This branch checks no permission outcome, so use it only for a tool on `always_allow`.